**whiteboard.md in the Zoom plugin**

`skills/rest-api/references/whiteboard.md` is the Zoom Whiteboard API reference inside the rest-api skill of the Zoom plugin, a partner-built Claude plugin in Anthropic's knowledge-work-plugins GitHub repository. The file is an endpoint inventory, a set of tables giving each operation's HTTP method, path, summary and operation ID. Its methods and paths are generated from the `paths` object of the official Zoom API Hub OpenAPI document, which is published at https://developers.zoom.us/api-hub/whiteboard/methods/endpoints.json.